**We have a BAA with Anthropic and we're also on Legacy ZDR. To turn on Enterprise Frontier Safeguards, should I confirm that our existing organization has no PHI? I could do it through our account team if the portal is the wrong place.**

Don't give that confirmation in either place. When a company holds both a Business Associate Agreement (BAA) with Anthropic and Legacy Zero Data Retention (ZDR), it shouldn't confirm that its current organization is free of protected health information (PHI). That applies to the Verification Portal, Anthropic's site for applying to programs, and equally to your account team.

The path for a company in your position is to use Enterprise Frontier Safeguards (EFS, in beta) in a new organization.